Migration of a Claude API integration from API version `2023-06-01` to API version `2026-10-21` is a three-step procedure, done in order. Step one switches the integration to `2026-10-21`. Step two updates the code for each breaking change that affects it, and also makes the code changes that the new SDK or CLI version needs. Step three tests the integration against `2026-10-21` before release. The version switch from step one should ship in the same release as the fixes from step two.